**Am I right that the Claude Compliance API has no dedicated call for a role's permissions, so fetching the role itself is the only request available?**

No, there is a dedicated call. The Claude Compliance API has an operation named "List Compliance Role Permissions", which lists the permissions of one Compliance Role:

```
GET /v1/compliance/organizations/{org_uuid}/roles/{role_id}/permissions
```

The path takes two parameters: `{org_uuid}` for the organization and `{role_id}` for the role. It extends the path used to get a single Compliance Role, `GET /v1/compliance/organizations/{org_uuid}/roles/{role_id}`, with a final `permissions` segment. So the role and its permissions each have their own endpoint, and the one ending in `/permissions` is the request to make when you want the permission list.